Nine tools make up the set available for working with Latch from Claude. Grouped by what their names mention, two refer to files (`list_files`, `get_file`), three to workflows (`list_workflows`, `get_workflow_schema`, `launch_workflow`), two to executions (`list_executions`, `get_execution`), one to task logs (`get_task_logs`) and one to workspaces (`list_workspaces`). Together they are the tools of the Latch MCP, shown on the LatchBio plugin listing in the Claude marketplace.